**`--enable-agent-sandbox` for a new GKE install**

The `--enable-agent-sandbox` flag turns on the Agent Sandbox add-on, which self-hosted Claude Managed Agents needs on Google Kubernetes Engine (GKE):

```bash
gcloud beta container clusters update <cluster> --enable-agent-sandbox
```

For a new install of the latest release, first upgrade the cluster to 1.36.3-gke.1767000 or later if you can. Where the add-on was already on, check whether you need to migrate, even if no sandboxes exist. If the cluster remains on an earlier version, hold automatic upgrades, install, and then migrate your sandboxes before the hold ends.